**Q: Tool lists for the listings, pricing and campaign merchant flows in commerce-agents?**

The anthropics/commerce-agents reference assigns them as follows.

The `catalog-listings` flow uses `search_listings`, `get_listing` and `stage_listing_update`, and its one presentation tool is `present_change_preview`.

The `pricing-promotions` flow uses `get_pricing_context`, `stage_price_update` and `stage_promotion`. It presents with `present_change_preview` and `present_metrics`.

The `marketing-campaigns` flow uses `get_campaign_performance`, `get_listing` and `stage_campaign`, and it presents with the same pair, `present_metrics` and `present_change_preview`.

All three flows include at least one `stage_*` tool, and the commerce-builder plugin's `/add-commerce-flow` command tells Claude to have the user restate the approval entries before wiring such a tool.